**Rows of the Financial Summary in the S&P Global IB/M&A tear sheet**

The Financial Summary table in the investment banking / M&A tear sheet of S&P Global's tear-sheet skill has eleven rows: Revenue, Revenue Growth %, Gross Profit, Gross Margin %, EBITDA, EBITDA Margin %, Operating Income, Net Income, Capex, Free Cash Flow and FCF Margin %. FCF stands for free cash flow. According to the skill, margins and FCF conversion matter as much as absolute scale in an M&A context, because a buyer is evaluating efficiency and cash generation potential.